**Watching a Claude Managed Agents session live from Python**

An application that needs to react to an agent's messages, tool calls and status changes as they happen reads the session's events over SSE (server-sent events). With the Anthropic Python SDK, that means entering a `with` block, looping over the stream, and branching on each event's `type` string. The beta method providing the stream is `client.beta.sessions.events.stream`, which takes the session's ID.

```python
with client.beta.sessions.events.stream(
    session_id=session.id,
) as stream:
    for event in stream:
        print(event.type)  # branch on this value
```